After an uneven year in the markets, a portfolio associate suspects that a client's mix of stocks, bonds and cash no longer matches the plan they agreed on. She needs a clear side-by-side view for the meeting.

The Allocation Review step of the `client-review` skill provides the layout. The skill belongs to the `meeting-prep-agent` plugin in Anthropic's `anthropics/financial-services` GitHub repository, and this step has Claude compare current with target allocation in a table. Its columns are Asset Class, Target, Current, Drift and Action, where drift is the gap between current and target. The table has seven rows:

- US Large Cap
- US Mid/Small
- International Developed
- Emerging Markets
- Fixed Income
- Alternatives
- Cash

Reading across a row, the associate sees where that class should be, where it is, how far it has moved and what action is noted.